A smart-home controller streams replies and drops the connection after 10 seconds of silence. Since adopting Claude Opus 5.6 with strict tool use (tools marked `strict: true`), it sometimes cuts off healthy streams. The developer also wonders what to do with a thermostat command that arrived only halfway.

When Claude Opus 5.6 streams strict tool calls or structured outputs, which are JSON replies shaped by a schema, the output comes in larger pieces. As much as 30 seconds can pass between events, so a short idle timeout like this one must be raised to tolerate that gap.

For the partial command, the signal is the `content_block_stop` event. A tool call that never received one is unfinished. The controller should discard it, neither running it nor sending it back in a later request. Such a stream can finish with an `error` event, which the code should expect.